A project manager at a consulting firm has to estimate how much work a Zoom account-management integration will be. Marcus asks the developers how many different calls are involved and how they break down, so that he can split the work among three people.

The Zoom Users API reference in the Zoom plugin, a partner-built plugin in Anthropic's knowledge-work-plugins repository, gives the counts. According to it, the Zoom Users API has 71 endpoint operations spread over 41 path templates. An operation is one method on one path, so a single template such as `/users/{userId}` can carry several operations. The operations fall into 4 tags: Users is the largest with 35, Groups has 21, Contact Groups has 8 and Divisions has 7. Marcus can see that nearly half the work sits under Users, with Groups next and the other two tags small.